A platform administrator at a retail group juggles a separate key for each subsidiary just to see whether a connector can be requested there.

On the Claude API's Get Connector Request Block endpoint, which retrieves the block that stops members from asking for one directory connector, the optional `organization_id` query parameter removes that chore. A `read:compliance_org_data` or `read:org_audit` key created for all of a parent organization's linked organizations can name a child organization to read instead of the one the key was created in. The value is the child's UUID or `org_`-prefixed ID:

```
GET /v1/organizations/connector_request_blocks/{directory_connector_id}?organization_id={organization_id}
```

The `read:compliance_org_data` scope works only while the Compliance API is enabled, and requests need `anthropic-beta: ce-connectors-2026-09-16`. The beta Connectors API covers Claude Enterprise organizations only, excluding Claude Platform (Claude Console) organizations and those with HIPAA readiness enabled.